Working alone on 10 selected BrowseComp browsing problems, Claude Fable 5 answered correctly in 68 of 70 runs in Anthropic's measurement. Its most expensive run cost $84 USD and was one of the wrong ones. An orchestrator setup on the Claude Platform, in which Fable 5 delegated to one Claude Sonnet 5 worker, peaked at $42 USD over 50 runs, within a measurement band of about 20%. All delegated runs were right, but that was a condition for choosing the problems.